**Matching batch results to eval cases**

Position in the output can't tell you which request an answer belongs to, because the Batch API may return Claude's results in any order. Every request therefore carries its own identifier, and no two in the same batch may share one. Suppose case `r041` is tested on three models: three requests exist, so each identifier combines the case with the model, giving `r041_claude-haiku-4-5` for Claude Haiku 4.5. The field that holds this value is `custom_id`.